**Which helpers build the user message in an MCP request?**

Go code written for ordinary Claude API calls creates user turns with `anthropic.NewUserMessage(anthropic.NewTextBlock(...))` and lists tools as `[]anthropic.ToolUnionParam`. A request that reaches a remote MCP server through the beta MCP connector uses the `Beta` counterparts from top to bottom. The text block comes from `NewBetaTextBlock`, the turn from `NewBetaUserMessage`, the messages form a `[]anthropic.BetaMessageParam`, the tools a `[]anthropic.BetaToolUnionParam`, and all of it lives in `anthropic.BetaMessageNewParams`.

```go
messages := []anthropic.BetaMessageParam{
    anthropic.NewBetaUserMessage(anthropic.NewBetaTextBlock("List my open tickets")),
}
tools := []anthropic.BetaToolUnionParam{
    {OfMCPToolset: &anthropic.BetaMCPToolsetParam{MCPServerName: "my-server"}},
}
```